**Q: What's actually in the file that the commercial-legal setup interview produces?**

The cold-start-interview skill of the commercial-legal plugin, part of Anthropic's claude-for-legal GitHub repository, fills in a template called the Commercial Contracts Practice Profile, a document describing how your contracts team works. Its headings run in this order:

1. Who we are
2. Who's using this
3. Available integrations
4. Playbook
5. Escalation
6. House style
7. Outputs
8. Seed documents reviewed
9. Review preferences
10. NDA triage preferences
11. Playbook monitor settings

"Who we are" describes the company and its contracts team, and it includes a line labelled "The thing that hurts", which records the pain point you named, written in your own words. "Seed documents reviewed" is a table of the agreements the interview read.